A company that builds hosted sandboxes or other agent infrastructure may want Claude Code preinstalled or running there for its users. Anthropic sets conditions for that: the company leaves the Claude Code binary unmodified, and it does not pay for, resell, or intermediate its end users' Claude usage. The company must also agree to the Commercial Terms of Service. These requirements for hosting Claude Code hold unless Anthropic and the company have mutually agreed to something else.